**Recovering when the server can't continue a conversation**

When a request that sent only new messages fails with `thread_not_found` on the Claude Messages API, the conversation can go on from the history your code kept. Send all of it again along with `system` and `tools`, marked `"thread": {"type": "create"}`. The response's `id` becomes the next `previous_message_id`. In message threads (beta), this recovery step is called a replay.